Indexes, pagination, realtime queries, workflows, storage and multi-tenant architecture are the areas a developer can explore when asking Claude how to scale a Convex application. Official Convex advice on these six subjects reaches Claude through the Convex connector in the Claude marketplace, and the tool responsible for delivering it is called `get_convex_scaling_guidance`.